**Q: We ship Claude Code telemetry through OpenTelemetry and I'd love to tell machines apart. Is there a way to get the hostname into the resource attributes?**

There is, starting with Claude Code 2.1.326. The release added `OTEL_RESOURCE_INCLUDE_HOST`, which puts two attributes, `host.name` and `host.id`, into the OpenTelemetry resource attributes. It is off by default, so this setting won't add those host fields until you turn it on yourself.